**Merge or overwrite? I can't predict what `agents.update()` does to an agent's `multiagent` block.**

The outcome depends on what the update sends. In Claude Managed Agents (beta), `multiagent` is the agent setting that configures delegation to other agents, and there are three cases:

1. **No `multiagent` in the update.** The stored block is kept in full.
2. **A different type from the stored one.** The whole block is replaced by what you sent.
3. **`multiagent_20261001` sent to an agent that already has that type.** Your values are merged into the stored block, level by level.

A merge lets you send only part of the block, but every object you do send needs its `type`. That applies to the outer block and to nested objects such as `workflows`.